`n_compactions` in this Python SDK example is an application counter that enforces a token budget with threshold compaction, the Claude Messages API beta that summarizes older context at a token threshold. Each `compaction` stop reason adds one. When the count times `TRIGGER_THRESHOLD` reaches `TOTAL_TOKEN_BUDGET`, the code appends a wrap-up request.

```python
client = anthropic.Anthropic()
messages = [{"role": "user", "content": "Help me build a website"}]
TRIGGER_THRESHOLD = 100_000
TOTAL_TOKEN_BUDGET = 3_000_000
n_compactions = 0

response = client.beta.messages.create(
    betas=["compact-2026-01-12"],
    model="claude-opus-5-6",
    max_tokens=16000,
    messages=messages,
    context_management={
        "edits": [
            {
                "type": "compact_20260112",
                "trigger": {"type": "input_tokens", "value": TRIGGER_THRESHOLD},
                "pause_after_compaction": True,
            }
        ]
    },
)

if response.stop_reason == "compaction":
    n_compactions += 1
    messages.append({"role": "assistant", "content": response.content})
    if n_compactions * TRIGGER_THRESHOLD >= TOTAL_TOKEN_BUDGET:
        messages.append(
            {
                "role": "user",
                "content": "Please wrap up your current work and summarize the final state.",
            }
        )
```